Users of a meal planning app can tap "think it through" for complicated diets, which changes how much Claude reasons on that one turn. The developer notices that the chat history stops being reused whenever someone taps it.

Claude prompt caching treats reasoning settings as part of the prompt. The thinking configuration, meaning its mode and, in extended mode, `budget_tokens`, is rendered into the prompt, so changing it always invalidates the cached message blocks. The effort setting, `output_config.effort`, is a little different: changing it can invalidate message blocks.

For both settings, the effect on the tools and system caches depends on the model. With thinking, those caches are invalidated on models that render the configuration ahead of them; with effort, some models invalidate them too. Holding the thinking configuration steady through a conversation avoids a guaranteed miss on the history.